**Q: I'm curious what Shahboz Ibragimov's mornings at Anthropic Japan looked like before he had agents doing things for him. Was it really that manual?**

A: By his own account, it was. Ibragimov, a business development representative on Anthropic's Japan team, wrote in October 2026 that most of his workflows had been manual until earlier that year. He spent a couple of hours each morning routing and qualifying leads, then wrote emails in Japanese or English. CRM updates got whatever time was left, and he was often a day or more behind on them. When his article on Claude Managed Agents came out, the arrangement had changed: his agents prepared most of that work before his day started, and his part was to review it.